Before switching its coding agent from Claude Opus 4.8 to Claude Opus 5, a maker of veterinary clinic software wants a fair trial. The draft test list holds mostly small chores, such as renaming a field or correcting a date format.

That list would understate the gain. Claude Opus 5 is built for complex agentic coding and enterprise work, with particular strength in long-horizon agentic tasks, meaning jobs that an agent carries through many steps. It is strongest on difficult coding: multifile features, larger refactors and end-to-end feature work. It also performs well on easier tasks such as single-turn edits, but there the difference from prior models is smaller.

A more revealing trial adds hard backlog items, such as splitting the appointment module apart or building vaccination reminders from database to screen, and gives the model each complete specification up front.